**Test plan for a Python tool loop that nudges a silent Claude agent**

The loop under test calls `client.beta.messages.create` in the Claude Python SDK, answers a `read_file` tool from a dictionary named `FILES` (keys `app.py` and `db.py`), and appends a beta turn-scoped system message as a reminder. It uses `QUIET_LIMIT = 5` and `MAX_REMINDERS = 3`. A silent step is a response with no text and no `thinking` text. Feed the loop prepared responses and check these outcomes.

**Tool results**

1. *Known path.* A `tool_use` block for `db.py` produces a `tool_result` whose `tool_use_id` equals the block's `id`, whose `content` is the file text, and whose `is_error` is false.
2. *Unknown path.* A request for `config.py` returns "File not found: config.py" with `is_error` true.
3. *Two calls in one response.* Both results share a single message with `"role": "user"`.

**Counters**

4. *Four silent steps.* No reminder is sent, and `quiet_steps` is 4.
5. *Five silent steps.* One reminder is sent, `quiet_steps` returns to 0 and `reminders` becomes 1.
6. *Twenty silent steps.* Exactly three reminders exist.
7. *Speech after two reminders.* The line `quiet_steps = reminders = 0` runs, clearing both counters.

**Ordering and exit**

8. *Position.* Each entry with `"role": "system"` and `"clear_at": "next_user_message"` comes right after the user message holding that step's tool results.
9. *Final response.* When `stop_reason` is not `"tool_use"`, the loop stops. The assistant content is the last entry, with no tool results and no reminder after it.